**I'm new to protocol design. When MCP people say "stateless", what do they mean, and why do they care?**

SEP-2575, the Model Context Protocol (MCP) proposal "Make MCP Stateless" created on 2025-06-18, gave a compact definition. A truly stateless protocol is one in which every request is self-contained and can be understood in isolation. In practice, a server reading one request does not have to remember earlier requests to make sense of it. The proposal called this highly desirable for three reasons: simplicity, scalability and reliability. MCP did not work that way by default when the proposal was written, because a required initialization handshake created session state that lasted for the whole connection.